Starting with Claude Code v2.1.319, updating a plugin also brings in any dependency it declares that is missing, as long as non-essential traffic hasn't been turned off. The usual limits remain: Claude Code won't install a `command`-source dependency or run a dependency's `headersHelper`. The update can be started from a shell with `claude plugin update` or from `/plugin` by choosing **Update now**.